How hard should a site try before giving up on a participant who no longer responds? A principal investigator writing a device trial protocol wants a concrete sequence to adapt.

The clinical-trial-protocol skill in the anthropics/healthcare GitHub repository includes an FDA clinical protocol template whose Section 7.3, Lost to Follow-Up, has customizable example text on this point. Before a participant is deemed lost to follow-up, the investigator or a designee makes every effort to regain contact. Where possible this means 3 telephone calls and, if necessary, a certified letter to the participant's last known mailing address, or local equivalent methods. The contact attempts should be documented in the participant's medical record or study file.

If the participant remains unreachable, he or she is considered to have withdrawn from the study, with lost to follow-up as the primary reason. The investigator can keep this wording or tailor it.